**Pointing support at the right Claude Tag API call**

Writing to support about the Claude Tag API, the beta for Claude Enterprise organizations only, calls for one specific value from the call in question. Look for it in the body of the response that the API sent back, and copy it into your message. An application that logs only the HTTP status won't have the value later, so keep the body of failed calls. The value to quote is `request_id`.